**Test customer for Linked billing**

A test customer is a second Claude organization that belongs to the developer and plays the customer's part in a first trial of Linked billing, the beta Claude API feature that bills requests to a customer's organization. Having two organizations lets the developer check which one pays. The test customer must pay Anthropic directly, either through invoiced billing or through credit that can pay for these requests.